Update Compliance Settings (`POST /v1/organizations/compliance_settings`), a beta endpoint of the Claude API, accepts a request that sets `state` to the value it already has. Such a request succeeds and leaves the resource unchanged. For example, sending `{"state": {"type": "enabled"}}` for an organization whose Compliance API is already enabled is not treated as an error, and the Compliance Settings stay as they were.